**The loop returned, but one job has not reported back**

A developer's tool loop on the Claude Messages API hands back its final response while a tool call is still in progress. The cause is the exit rule: a basic manual loop treats the first `stop_reason` that differs from `tool_use` as the end of the work. Moving to the SDK tool runner, the helper that executes tools automatically, does not fix this, because it has the same gap. Calls that keep running past a response come from async tools, and only a purpose-built async tool loop supports them.